Sometimes a single Claude API call has to run under a different saved login while the default of the Anthropic CLI (`ant`) stays as it is. Two forms handle this. One sets a variable in front of the command, as in `ANTHROPIC_PROFILE=<name> ant models list`. The other passes the profile name as a flag placed before the subcommand:

```sh
ant --profile <name> models list
```